Kofi, a platform engineer, can run his tool server on a laptop but has no picture of the path from there to a real deployment. He wants one syllabus that begins with how messages pass between the two sides and ends with how to ship.

Claude Academy's course "Model Context Protocol: Advanced topics" follows that path. It covers the technical implementation of Model Context Protocol (MCP) servers and clients, from basic message passing to production deployment strategies. The material comes in three parts. "Core MCP features" covers sampling, progress notifications and roots. "Transports and communication" explores the JSON message protocol, the STDIO transport for local development, and the complexities of StreamableHTTP. "Assessment and next steps" closes the course. For his deployment questions, Kofi will find the transport trade-offs in the second part.